Connector permissions on Claude Enterprise custom roles don't reach members who hold the User, Admin, or Owner role. Those members see every connector (a connected app or service such as Slack) that is enabled for the organization, subject to the organization-wide tool policies set per connector. Owners and Admins always see every connector so that they can configure it, regardless of any role's connector permissions.